**A `closed` sandbox that won't start because of DNS on its node**

Reaching a DNS server on its own node is enough to keep a `closed`-mode sandbox from starting in self-hosted Claude Managed Agents, on every kind of Kubernetes cluster. That mode is meant to give sandbox pods no DNS server. The address in the failure may be the cluster DNS address, because NodeLocal DNSCache can respond there too. The remedy is to disable NodeLocal DNSCache, or LocalDNS on Azure Kubernetes Service (AKS), and then bring `gke.dns` in `cma-values.yaml`, if it is set, in line with the change.